**Q: I'm new to this. What is "meta-prompting," and which model does Hebbia use for it?**

Meta-prompting means creating prompts that generate other prompts. For Hebbia, the AI platform for knowledge work, the technique makes it possible to automatically produce optimal prompts for different types of analysis tasks. The model is Claude Sonnet. In Hebbia's Claude customer case study, Product Manager Divya Mehta said: "All of our meta-prompting in Hebbia is done using Sonnet." The case study calls meta-prompting a cornerstone of how Hebbia uses Claude internally to build key platform features.